An HTTP 400 response when enabling a workload identity federation rule for a workspace can mean that the rule is archived. In the Claude API, archived rules are turned away with that status by Add Federation Rule Workspace, the beta endpoint at `POST /v1/organizations/federation_rules/{federation_rule_id}/workspaces`. A caller who sees a 400 from this request should check whether the rule named in the path has been archived.